Six read-only string attributes describe each tunnel certificate that the Anthropic Terraform provider lists. Two are identifiers (`id` and `tunnel_id`), one is the certificate's `fingerprint`, and three are timestamps (`created_at`, `expires_at` and `archived_at`). Together they make up the nested schema of every entry in `items`, the list that the `anthropic_beta_tunnel_certificates` data source returns.

```hcl
data "anthropic_beta_tunnel_certificates" "certs" {
  tunnel_id = "tnl_..."
}

output "created_times" {
  value = data.anthropic_beta_tunnel_certificates.certs.items[*].created_at
}
```